Asking "what should I work on today" or "anything new on my accounts this week" is one way a seller using the partner-built Common Room plugin can request a review of recent changes. Champion-focused requests such as "track my champions" and "which of our champions changed jobs" work as triggers too, as do "watch these accounts" and "what changed on my accounts". All six phrasings are declared triggers of the same skill, `watchlist`, which monitors accounts and champions for what changed since the last check.